**Editing `tools:` through `#params` in the Anthropic Ruby SDK tool runner**

`#params` exposes the request parameters of the Anthropic Ruby SDK's beta tool runner (`client.beta.messages.tool_runner`), and what happens when `tools:` is changed through it depends on the runner's mode. With `thread: false`, where the whole history goes out with every request, the change works but misses the prompt cache. On a message thread, which is the default, the runner raises `Anthropic::Errors::Error`. `GetWeather` here is an `Anthropic::BaseTool` subclass:

```ruby
# works only when the runner was created with thread: false
runner.params.update(tools: [GetWeather.new])
```